Time fields such as `evaluated_at` and `attested_at` in a Security posture results response from Claude Platform's Compliance API come in two precisions. A time has either six fractional digits, as in `2027-02-09T09:00:02.417305Z`, or none at all. Because the written form varies, code should parse these RFC 3339 UTC values and compare them as times, not as strings.